**Q: I thought new staff would just get an account the first time they signed in to Claude for Government. Instead they're being turned away, and the Readiness page lists "Add a routing rule". What am I missing?**

Your tenant needs at least one routing rule that points at an active organization. Until such a rule exists, anyone without an account yet is refused, which is what the unfinished **Add a routing rule** check on the tenant admin portal's Readiness page is telling you. As tenant administrator, you resolve it under **Routing rules**. Check one prerequisite first: the rule has to target an active organization, so a tenant with none needs you to create one on the **Organizations** page before you add the rule.